No `batch` entry shows up in Anthropic's example of a Claude workspace's default rate limits response, although the example organization response lists a batch group with an `enqueued_batch_requests` limit. Concluding that the workspace can enqueue without a cap would be wrong. It simply has no override for that group and inherits the organization's limits. This rule covers any group missing from `data` when the Rate Limits API workspace endpoint returns its default, overrides-only response.